**The fallback inference geo of a Claude API Workspace**

When a request does not specify an inference geo, the Workspace supplies one, either `"global"` or `"us"`, with `"global"` used if nothing was configured. If the Workspace's `allowed_inference_geos` is a list, the fallback has to appear in it, so `["us"]` pairs with `"us"`; with `"unrestricted"` the membership rule does not apply. The beta Create Workspace endpoint (`POST /v1/organizations/workspaces`) takes this fallback as `data_residency.default_inference_geo`.

```json
{
  "name": "Batch jobs",
  "data_residency": {
    "allowed_inference_geos": "unrestricted",
    "default_inference_geo": "us"
  }
}
```